Before sending a Claude Code session to a freelance designer, Noor expanded everything she could. One item still appeared as a tidy summary box: the findings list from running `/code-review`. She is tempted to conclude that whatever she can't expand, the designer can't read either.

That conclusion is unsafe. Recipients of a shared Claude Code cloud or Remote Control session can read tool inputs and results, including those behind connector widgets and artifact cards. The **Verbose** view expands tool calls, but some content may still show only as a card there, as the `/code-review` findings list does. In that case the sharer should assume recipients can read the tool input and result behind the card.

Noor should treat the review's input and output as visible to the designer, and keep the session **Private** if they hold something the designer shouldn't see.